**Errors caused by `organization_id`**

On List Plugin Versions, an endpoint of Anthropic's Plugins API for Claude Enterprise organizations, the `organization_id` query parameter selects an organization to read and can produce two status codes. A value that is neither a UUID nor an `org_`-prefixed ID returns a 400. A 404 is returned for an organization that is not a child of the key's parent organization, or for one where the Plugins API is not available.